The **Details** tab of a deployment in the Foundry portal, found under **Build** > **Models**, shows the API key for Claude in Microsoft Foundry. It is the place to go when a request fails with `401 Unauthorized` or `Invalid API key`. Compare the key displayed there with the one your application sends and correct any difference. Requests that authenticate with Microsoft Entra ID have a separate check, which is whether the access token is still valid.